A developer has inherited a shopping assistant for a garden-supply store and is about to add a tool that writes to the cart. She wants one place that says which safety rules the reference design enforces and where each lives in the code.

The commerce-trust-safety skill, part of the commerce-builder Claude Code plugin in the GitHub repository anthropics/commerce-agents, is that list. It covers the rules the reference shopping and merchant agents enforce in code for third-party content, writes, identity and memory, names the module behind each rule, and adds two rules for adversarial evals. It is meant to load when handling untrusted tool results, guarding a write tool, or scoping what an agent remembers. The repository's `docs/safety.md` lists the same rules. For merchant staging, guardrails, approval and marketplace posture, she needs the separate commerce-merchant-operations skill.

```bash
claude plugin marketplace add anthropics/commerce-agents
claude plugin install commerce-builder@claude-commerce-agents
```